**Publish to org**

**Publish to org** is the option a member of a Claude Team or Enterprise organization selects to publish their own skill or plugin to the organization. The member opens the skill or plugin and selects it there. An Owner should first have checked that the organization's **Publishing** setting is **Open** or **Requires review**. Once the item is published, and approved if review is required, the Owner can add it for everyone.